One learner has never used AI but saw something a friend made and wants to know how it was done. Another is new to it and hopes for help at work. A third has chatted with Claude, Anthropic's AI assistant, for some time and suspects there is more to it. All three are the intended audience of Claude 101 on Claude Academy, which accepts any starting point.